**Detail card description in the Connectors Directory**

The detail card description is text about a connector that its author writes in the Claude Connectors Directory submission portal, the developer portal at claude.ai/directory/manage. Anthropic can't edit it. The disclaimer text shown on connector cards works differently: it is general wording, and it isn't customizable per partner.